To do incident work in Slack, Claude needs connections, repositories, and skills, and it needs them in the right channels. Claude Tag on-call, available on the Team and Enterprise plans, gathers these into one package that setup creates and attaches to the channels chosen along the way. If the team schedules routines in those channels, a morning incident digest for example, they run next to that package. The package is an Access bundle, and it is what the organization's on-call consists of.